**`networking`: state it in every environment config**

`networking` on a Claude Managed Agents environment (the reusable sandbox config) offers two choices, `limited` and `unrestricted`. Always write one of them explicitly and avoid depending on the API default. `limited` is preferred, opened only as far as the job requires through `allowed_hosts`, `allow_package_managers: true` or `allow_mcp_servers: true`. `unrestricted` is for the case where the agent has to reach hosts that cannot be listed in advance.